**Searching for a way to delete a deployment**

An engineer tidying up deployments on Claude Models on Google Cloud (Anthropic managed) will find no delete permission among the eight deployment permissions. The available write actions are all `POST` requests held by the Admin and User roles. Creating at `/v1/deployments` needs `deployments.create`, and updating at `/v1/deployments/{deployment_id}` needs `deployments.update`. Appending `/run`, `/pause` or `/unpause` to that path calls for `deployments.run`, `deployments.pause` or `deployments.unpause`, while appending `/archive` calls for `deployments.archive`.